# Troubleshooting Priority Tier on the Claude Messages API

These entries apply to organizations with an existing Priority Tier commitment. Service tiers are legacy, and commitments are no longer sold.

**A request did not run at Priority Tier.** Look at `usage.service_tier` in the response, which names the tier that was assigned. Next, check the request's `service_tier` parameter: `"standard_only"` restricts it to standard capacity, whereas the default `"auto"` tries Priority Tier and falls back to other capacity.

**It is unclear whether the request was eligible.** With `service_tier="auto"` and a model that has a Priority Tier commitment, the response includes headers like these:

```text
anthropic-priority-input-tokens-limit: 10000
anthropic-priority-input-tokens-remaining: 9618
anthropic-priority-input-tokens-reset: 2025-01-12T23:11:59Z
anthropic-priority-output-tokens-limit: 10000
anthropic-priority-output-tokens-remaining: 6000
anthropic-priority-output-tokens-reset: 2025-01-12T23:12:21Z
```

Their presence signals eligibility, even for a request that was over the Priority Tier limit. Headers alone therefore do not prove that the request ran at Priority Tier; the `usage` field answers that question. The `remaining` values cover input and output separately, and the `reset` values are timestamps.

**A request was declined although Priority Tier capacity remained.** Priority Tier does not bypass rate limits. A request assigned to it pulls from the Priority Tier capacity and from the regular rate limits together. When servicing it would exceed the rate limits, the API declines it.